**Seeing how much Claude usage runs in fast mode**

*A couple of our teams started using fast mode and I'm curious how it compares with normal traffic. Can the org usage report tell them apart?*

It can, with the `speed` dimension. On `/v1/organizations/usage_report/messages` (legacy Usage and Cost API, Claude Console organizations), `group_by[]=speed` separates standard from fast mode usage. The matching filter is `speeds[]`, and its two valid values are `standard` and `fast`. For the comparison, group by speed and model:

```bash
curl "https://api.anthropic.com/v1/organizations/usage_report/messages?\
starting_at=2026-02-01T00:00:00Z&\
ending_at=2026-02-08T00:00:00Z&\
group_by[]=speed&\
group_by[]=model&\
bucket_width=1d" \
  -H "anthropic-version: 2026-10-21" \
  -H "x-api-key: $ANTHROPIC_ADMIN_KEY"
```

To see fast mode usage alone, replace `group_by[]=speed` with `speeds[]=fast`.